The `inbox_user` and `inbox_queue` resources govern inbox access in Zoom Contact Center, as the Zoom plugin's granular OAuth scopes reference lists them. For users, `contact_center:read:inbox_user:admin` gets an inbox's users, `contact_center:write:inbox_user:admin` assigns them and `contact_center:delete:inbox_user:admin` unassigns them. For queues, `contact_center:write:inbox_queue:admin` assigns access and `contact_center:delete:inbox_queue:admin` removes it. The read scope for queues uses a different resource name: `contact_center:read:list_inbox_queues:admin`.